`folder-websites` is a skill in the Folder plugin listed in the Claude Marketplace. It covers putting a folder from Folder online as a website and taking that site down. The site can sit at a free name on folder.dev or at a domain the person owns. The skill is meant for requests to publish a site, a portfolio or a folder of pages.